Agent teams and shared state both involve agents working autonomously, and Anthropic's "Multi-agent coordination patterns" separates them by whether agents need each other's findings. Agent teams, persistent workers under a coordinator, fit when agents handle separate partitions that don't interact. Shared state, a common store that all agents read and write, fits collaborative work where findings should flow between agents in real time. Once teammates need to communicate with each other rather than only share final results, Anthropic says shared state makes that more natural.